The Finance plugin is an optional part of setting up contract to ledger extraction in Claude Cowork, the workflow in which Claude pulls ASC 606 revenue recognition fields from executed contracts into an intake sheet. It supplies close-week skills such as /journal-entry as a starting point. If an admin manages plugins and Finance is not available yet, skip adding it, because the extraction prompt works without the plugin.